A procurement officer is comparing bids from fourteen suppliers, each delivered as a PDF. She has several questions about every bid, and at the end she must leave a record showing which answers she checked and which looked doubtful.

The CiteLLM connector for Claude, found in the Claude marketplace, supports review at this scale. CiteLLM says a user can review as many as 20 PDFs and 100 answers at once. Her fourteen bids fit under the PDF limit, provided that the answers reviewed together number no more than 100.

During review, she marks each answer one of two ways: approve it or flag it. Every answer is cited to its page and passage, so she can look before deciding. When she finishes, CiteLLM offers two exports for an audit trail: a highlighted PDF, or an evidence report.